New to his hospital network's Claude Enterprise account, a facilities planner freezes at the model picker every time he opens a conversation. He worries about choosing wrong and having to start over.

When in doubt, he should begin with his organization's default model. The choice isn't final: he can switch the model mid-conversation if the task turns out to need more depth, such as when a quick question about room bookings grows into a full scheduling analysis.

Which model he starts on depends on the admin's setting. If the organization uses the Anthropic recommended default, that is Claude Sonnet in chat and the unified Claude experience, and Claude Opus in Claude Code and Claude Cowork. An organization that picked its own default may start him on a different model.